Claude Fable 5.2 has a rate limit of its own, apart from the combined limit that Claude Fable 5.1 and Claude Fable 5 share. Claude Mythos 5.2 is arranged differently. It has no separate limit and instead shares one combined rate limit with Claude Mythos 5.1 and Claude Mythos 5.